ArchiveThread archives one session thread in Claude Managed Agents (beta). Session threads are the per-subagent event streams found in multiagent sessions. The operation is a `POST` to the thread's path with `/archive` appended:

```
POST /v1/sessions/{session_id}/threads/{thread_id}/archive
```

The Python and TypeScript SDKs expose it as `client.beta.sessions.threads.archive`, while the Go SDK calls it `client.Beta.Sessions.Threads.Archive`.